**How do I turn on an Agent Skill in a Claude Messages API request? Do I just name it somewhere?**

Naming it is only half of the setup. A Messages API request needs two things:

1. List each Skill in `container.skills`, giving both its `type` and its `skill_id`.
2. Include the code execution tool in the request.

The code execution tool is required because Skills run in that tool's container. When you want several Skills in one request, each one gets its own `type` and `skill_id` in `container.skills`. Setup differs by product, so this applies to the Messages API specifically. Managed Agents instead uses the agent's `skills` array or a GitHub repository mounted on the session.